**I'm wary of connecting an AI to our routing setup. If we use the LeanData MCP, does Claude end up deciding what's allowed instead of LeanData?**

No. The Claude marketplace listing for the LeanData MCP, a plugin that connects Claude to LeanData Orchestration and Scheduling, describes a division of labor: "Claude does the reasoning, and LeanData enforces your rules and permissions throughout." According to that listing, the reasoning about a conversational request is Claude's part, while enforcement of your organization's rules and permissions stays with LeanData the whole way through.